A portfolio manager reading a valuation asks how much the price would move if the discount rate or long-run growth assumption were somewhat off. The analyst who built the model is unsure how wide a range to show him.

Task 3 (Valuation Analysis) of the initiating-coverage skill, part of the equity-research plugin in Anthropic's anthropics/financial-services repository, gives specific widths. For a discounted cash flow (DCF) model, the sensitivity analysis should cover realistic ranges: ±200-300 basis points for the weighted average cost of capital (WACC) and ±100 basis points for terminal growth. A basis point is one hundredth of a percentage point, so the analyst would move WACC two to three points in each direction and terminal growth one point. The success criteria for Task 3 also call for 2-way sensitivity tables, which vary two inputs together.